Following a hosting outage, a PHP storefront for handmade ceramics rebuilds its list of unanswered tool calls and starts working through shipping quotes. Some of that effort is wasted on calls that no longer need an answer.

With Claude Managed Agents async tools (in beta, header `managed-agents-2026-04-01`), two groups of calls come off the pending list based on the state of the thread that made them:

- Calls from a `terminated` thread, because that thread accepts no further input.
- Calls from an idle thread whose latest `session.thread_status_idle` event has `retries_exhausted`, because the server closes those calls when the thread next runs.

The storefront matches each idle event to its thread by `session_thread_id`. PHP spells it `sessionThreadID`, Java `sessionThreadId`, and C# and Go `SessionThreadID`.